**Claude Code Setup hook: how do I keep my install job separate from my cleanup job?**

Give each job its own matcher. A matcher is the value that decides whether a hook runs when its event fires, and for the `Setup` event it corresponds to the CLI flag that triggered the hook. There are two values:

| Matcher | When it fires |
| :- | :- |
| `init` | `claude --init-only` or `claude -p --init` |
| `maintenance` | `claude -p --maintenance` |

Set `"matcher": "init"` on the install hook and `"matcher": "maintenance"` on the cleanup hook. Both `--init-only` and `-p --init` map to `init`, while `maintenance` is reached through `--maintenance` in non-interactive mode with `-p`.